The stop reason `budget_reached`, reported with `idle` status in Claude Managed Agents (beta), cuts off both controls that a client has over dynamic workflow runs. Stopping runs takes a `user.message` to the agent, and continuing them takes one as well. While the session is `idle` with `budget_reached`, that message returns 400. The client raises the budget or removes it first, and then sends the stop or continue request. A budget's amount is given in cents, so "500" is $5.